**Order of checks in a hand-written Claude tool loop**

Paused turn, tool calls, token cutoff without text, final answer: the Claude Cookbook's manual zoom-tool loop in Python examines every Messages API response in that sequence. A match on any of the first three extends `messages` and goes around again. The outline below elides the branch bodies and two extra guards on the cutoff branch (non-empty content, and one nudge only). The request being repeated is `client.messages.create` with `max_tokens=8192` and the image-magnifying tool definition `ZOOM_TOOL`.

```python
while True:
    response = client.messages.create(
        model=model, max_tokens=8192, tools=[ZOOM_TOOL], messages=messages
    )
    if response.stop_reason == "pause_turn":
        ...
        continue
    tool_calls = [block for block in response.content if block.type == "tool_use"]
    if tool_calls:
        ...
        continue
    if response.stop_reason == "max_tokens" and not any(
        block.type == "text" for block in response.content
    ):
        ...
        continue
    return "\n".join(block.text for block in response.content if block.type == "text")
```